**I need to give one of the Ruby SDK's cloud clients a proxy. Is that an accepted option, or do those clients lack it?**

It is accepted from Anthropic Ruby SDK 2.23.0, released on 2026-12-18. That version made the SDK's cloud clients accept three options:

- `proxy`
- `stream_idle_timeout`
- `webhook_key`

All three were added to cloud clients in the same change, so a single upgrade to 2.23.0 covers them. If your application pins the Anthropic Ruby SDK at 2.22.0 or an older version, raise the pin to 2.23.0 or later before passing `proxy` to a cloud client.